**Replacing defaults with a team's real positions in 15 minutes**

Positions pulled from signed agreements, an escalation matrix with dollar thresholds and automatic escalations, a one-thing deal-breaker, house style and a destination for renewal alerts all come from the 15-minute route. So do the team's actual stances on LoL (limitation of liability), indemnity, DPA (data processing agreement), term and governing law, tuned to whether it sells or purchases. This route is the full setup offered by the cold-start-interview skill of the commercial-legal plugin in Anthropic's claude-for-legal repository.